Text generation, coding and image analysis are not reserved for a single Claude model. A developer who needs to analyze an image or produce code can do so with any of the three Claude families, because these abilities belong to the core set that they hold in common. That shared set is found in the fastest family, Claude Haiku, as well as in the balanced Claude Sonnet and the most intelligent, Claude Opus.